To confirm that prompt caching worked on, say, the third turn of a Claude Messages API conversation, check two things in the response. `usage.cache_read_input_tokens` should be high, and the `diagnostics` field should be `null`. Provided the request passed the second turn's response `id` as `previous_message_id`, that combination means the cache hit. The `diagnostics` field is the result of cache diagnostics, the opt-in feature that compares a request against an earlier one and reports the first point where they diverge.